Lena, an evaluation consultant, usually goes over a client's printed logic model with a highlighter, marking the steps that seem to rest on hope more than evidence. She wonders whether a diagram could arrive with that marking already done.

Claude Academy's youth mentoring example shows Claude doing this in chat. Its theory-of-change diagram, a chain of boxes from program inputs to graduation, joins the boxes with color-coded arrows. Amber marks links that rest on assumption more than data, and a legend distinguishes weak assumption from stronger evidence. A note invites the reader to click any arrow for its underlying assumption, and follow-up buttons ask what would break a link and what should be measured. Lena can describe a client's program, ask for clickable arrows and ask where the weak links are. Claude's ratings are a reading of the program, not a verdict.